Finishing with a plugin tailored to the business and a first task already done is the outcome that one Claude Academy resource promises to small business users. To get there, the learner installs the Claude for Small Business plugin, looks through its contents, customizes it, and runs an initial task. That resource is titled "How to install and use the Claude for Small Business plugin".